**Formula for total prompt tokens on a cached Claude request?**

Add three fields from the response's `usage` object: `input_tokens + cache_creation_input_tokens + cache_read_input_tokens`. With the Claude Python SDK:

```python
total_prompt_tokens = (
    response.usage.input_tokens
    + response.usage.cache_creation_input_tokens
    + response.usage.cache_read_input_tokens
)
```

Each field covers a different share of the prompt. `input_tokens` is the uncached remainder processed at full price, `cache_creation_input_tokens` is what this request wrote to the prompt cache, and `cache_read_input_tokens` is what it was served from the cache. Reading `input_tokens` alone undercounts the prompt whenever caching is active, and by a wide margin in long conversations where most of the history comes from the cache.